The Claude Security plugin for Claude Code develops each suggested fix in a scratch copy of the repository, away from the working tree. The user's own checkout and index are never touched. After a fix is written, agents independent of the one that wrote it review the change. That review includes examining the project's tests against the change and taking a fresh look at the diff, on its own terms, for anything new it might introduce.